# Moving Claude API conversations to a new database without losing thinking

A storage migration rarely returns data byte for byte. That matters for applications that replay `thinking` blocks to the Claude API: under preserved thinking, a prefix check confirms that the conversation ahead of each replayed block is unchanged. Several differences that a new store typically introduces are tolerated, and a migration plan can accept them without a workaround.

1. **A JSON column that re-sorts keys.** Key order is not compared.
2. **A driver that reads integers back as floats.** `1` and `1.0` count as the same value.
3. **A schema that stores all content as blocks.** String content and a single text block with the same text are equivalent.
4. **A text column that trims values.** Whitespace at the beginning or end of a text block is disregarded, and so are text blocks made only of whitespace. The allowance names the edges of a block, so it gives no cover for changes inside the text.
5. **A tool table with no stable sort order.** The `tools` array is compared as a set keyed by name. Any order passes, provided each tool is itself unchanged.
6. **A new object store for attachments.** An image or document URL may be rotated or re-signed when it serves the same bytes. Copy the files as they are, because a pipeline that converts or recompresses them no longer meets that condition.

To verify the migration, capture requests at the HTTP layer before and after the cutover and compare those. A capture rebuilt from ORM or domain objects hides the re-serialization that the check catches. Differences that match the six items above can be recorded as checked and fine.